`Invalid pagination cursor for 'after_id'` is the message that the chat and chat message endpoints of the Claude Platform Compliance API return when they cannot decode a cursor; it names the parameter, `after_id` or `before_id`. The Activity Feed words its error differently and echoes the value, as in `Invalid activity_id format: 'activity_invalid123'`, when that value is neither a cursor the API issued nor a well-formed activity ID. Both responses are 400 errors of type `invalid_request_error`.